**Q: I wrote a generic helper that accepts `*pagination.Page[T]` and it works for workspaces, but the compiler rejects workspace service accounts. Don't all these list calls in the Anthropic Go SDK return the same type?**

They return two different pagination types. In the Anthropic Go SDK (anthropic-sdk-go), the lists of workspaces and workspace members use `pagination.Page`, while the lists of workspace rate limits, workspace service accounts and organization rate limits use `pagination.PageCursor`. A helper typed for one will not accept the other.

- `client.Organization.Workspaces.List` returns `*pagination.Page[anthropic.Workspace]`.
- `client.Organization.Workspaces.Members.List` returns `*pagination.Page[anthropic.WorkspaceMember]`.
- `client.Organization.Workspaces.RateLimits.List` returns `*pagination.PageCursor[anthropic.WorkspaceRateLimit]`.
- `client.Organization.Workspaces.ServiceAccounts.List` returns `*pagination.PageCursor[anthropic.ServiceAccountWorkspaceMember]`.
- `client.Organization.RateLimits.List` returns `*pagination.PageCursor[anthropic.OrganizationRateLimit]`.

Each of these methods returns an error as its second value.